Claude Desktop 20.3155.0 or later on third-party (3P) can ask users again what kind of work they do after each reset of a Windows virtual desktop that doesn't keep their data. Claude can then start the guided setup again as a new task. The app skips the question in two cases. One is that Windows signed the user in with a temporary profile. The other is that Windows created the user's profile folder less than a day ago, and the desktop is a remote session, runs multi-session Windows, or has a profile tool such as Citrix Profile Management.